**There's no "attested as" value in the `attestation` object of the Compliance API Security posture response. How do I know what kind I'm looking at?**

On an automatic control there is only one possibility: any attestation the response shows is an accepted risk. On a manual control, both Completed and Accepted risk attestations are shown, and while one is in effect the `status` names it, as `attested_completed` or `attested_accepted_risk`.

Automatic controls have an extra condition. The attestation is tied to the value it was saved on, and it is not in effect while the value the check reads differs from that one. So a visible accepted risk is not necessarily active; its `state` field tells you whether it is.